**I'm building on the Claude API in Python and want one agent to split a big job across several others. How does Anthropic's orchestration mode example describe that to the model?**

It gives the main agent a custom tool named `Workflow`. The tool's description says that it splits a large task into independent subtasks, runs them as parallel agents and collects their results. The model supplies one required argument, `subtasks`, which is an array of strings. Each string is the prompt for one parallel agent:

```python
"input_schema": {
    "type": "object",
    "properties": {
        "subtasks": {
            "type": "array",
            "items": {"type": "string"},
            "description": "Independent subtask prompts to run as parallel agents",
        }
    },
    "required": ["subtasks"],
},
```

One request can spawn many subagent conversations, so token usage multiplies with the fan-out.